**A conversation over a pod spec: dropping the sidecar for Idira SWA**

Two engineers are planning a Kubernetes service that calls the Claude API through Workload Identity Federation. Its identity is a JWT-SVID, a short-lived JWT that Idira Secure Workload Access (SWA) issues for a SPIFFE ID.

**Ana:** Do we have to run spiffe-helper as a sidecar?

**Tomas:** No. The Anthropic SDK can read a file that spiffe-helper keeps current, or it can call a token provider, a function of ours that fetches the JWT-SVID from the SWA Agent. The provider holds the JWT-SVID in memory. It needs a third-party SPIFFE library and not every language has the option, but Python does.

**Ana:** Which setup steps does that change?

**Tomas:** It replaces the last four: running spiffe-helper, setting the variables for the file, calling the API, and checking the result. The issuer, rule, and service account are still required.

**Ana:** How does our container reach the agent?

**Tomas:** A `hostPath` volume mounts `/tmp/swa-agent/public` at that same path in the application container. Then we set this:

```bash
export SPIFFE_ENDPOINT_SOCKET="unix:///tmp/swa-agent/public/api.sock"
```

On a VM or bare-metal host the value would be `unix:///run/swa-agent/api.sock`.

**Ana:** Can we mount it in the other containers too, for convenience?

**Tomas:** We should limit which processes reach it. Any process able to fetch our workload's JWT-SVID can call the Claude API as our workload.

**Ana:** And the draft federation rule, written for spiffe-helper's SPIFFE ID?

**Tomas:** Check it. With a provider, the rule has to match the workload's own SPIFFE ID, and that can differ from spiffe-helper's.